**Code review: registering an MCP App UI resource in TypeScript**

The server code under review registers a widget with `registerAppResource` and `RESOURCE_MIME_TYPE` from `@modelcontextprotocol/ext-apps/server`. Here `widgetHtml` is the widget's bundled HTML string.

```ts
registerAppResource(server, "My Widget", "ui://my-app/widget.html", {}, async () => ({
  contents: [
    {
      uri: "ui://my-app/widget.html",
      mimeType: RESOURCE_MIME_TYPE,
      text: widgetHtml,
    },
  ],
}));
```

**Comment 1: request a borderless frame.** The content entry has no `_meta.ui` object. On Claude web the widget already appears without a border, since that is the default there, but other hosts behave differently and may place it inside their own bordered card. Adding `prefersBorder: false` states the intent and keeps the app portable.

**Comment 2: allow the host font origin.** During the `connect()` handshake, Claude sends the widget a `hostContext` object whose `styles.css.fonts` field holds `@font-face` rules for Anthropic Sans, served from `https://assets.claude.ai`. The widget passes those rules to the SDK helper `applyHostFonts`, but the font files load only if that origin is listed in `_meta.ui.csp.resourceDomains`.

**Comment 3: keep that list short.** Every origin in `resourceDomains` is also added to `script-src` and `style-src`, so list only origins you trust to serve executable code. Bundle third-party fonts into the widget rather than allowlisting a public CDN.

The revised registration:

```ts
import {
  registerAppResource,
  RESOURCE_MIME_TYPE,
} from "@modelcontextprotocol/ext-apps/server";

registerAppResource(server, "My Widget", "ui://my-app/widget.html", {}, async () => ({
  contents: [
    {
      uri: "ui://my-app/widget.html",
      mimeType: RESOURCE_MIME_TYPE,
      text: widgetHtml,
      _meta: {
        ui: {
          prefersBorder: false,
          csp: { resourceDomains: ["https://assets.claude.ai"] },
        },
      },
    },
  ],
}));
```